Sending a PDF or an image to the Claude API from Rust needs no base64 step in your own code, because the beta Rust SDK encodes the bytes. For a PDF, call `DocumentBlockParam::from_pdf_bytes(bytes)`. For an image, supply the bytes and a media type to `ImageBlockParam::from_bytes`, convert with `.into()`, and place it beside any text:

```rust
let msg = MessageParam::user([
    ImageBlockParam::from_bytes(bytes, Base64ImageSourceMediaType::Png).into(),
    ContentBlockParam::text("..."),
]);
```